**I read that environment variable credentials don't work with self-hosted sandboxes. So they're off the table now that we run our own Claude Managed Agents server, right?**

They are available to you. That statement in the hosted guides is about the hosted service, and it does not describe a self-hosted Claude Managed Agents server. Your own server accepts environment variable credentials, provided that its egress gateway is turned on.

An environment variable credential lets an agent's commands call a service while the sandbox holds just a placeholder for the secret. The gateway, a proxy named `cma-egress` that ships in the release archive, swaps in the real value on requests to the hosts that the credential lists. It is off by default, so enable it before creating such a credential.